Sandboxing and permissions for interactive user interfaces over the Model Context Protocol (MCP) are being extended, and the security model behind them is being formalized. Ido Salomon (@idosal), a lead of the MCP Apps Working Group, champions this work. The charter of that group, initial version 2026-05-21, lists it with In Progress status under the title "Formalize security model and extend sandboxing and permissions".